An engineer at a young logistics startup is prototyping a tool that calls Claude from code, and he asks whether his company's membership in Claude Startups can offset the early usage bills. It can, up to a set amount. Anthropic's changelog entry of October 6, 2026 said that members can get a one-time $1,000 credit for the first-party Claude API through the Claude Console.

Two details shape his planning. The credit is one-time, so he should count the $1,000 once in his budget and not as a recurring allowance. It is also tied to a specific route: it covers the first-party Claude API, and it comes through the Claude Console.